Which framework requirements a control maps to, who owns the control, what evidence supports it and how effective it is are all recorded in one component of Anthropic's `compliance-tracking` skill. That component is the control inventory. The skill belongs to the Operations plugin in the anthropics/knowledge-work-plugins repository, and its other components are the audit calendar, evidence management and gap analysis.